**How do I shut down an MCP tunnel through the Claude API?**

*I created an MCP tunnel for a test and I'm done with it. Which call gets rid of it, and can I bring it back later if I change my mind?*

Use the Archive Tunnel endpoint of the Claude API's Tunnels API. Send a POST request with the tunnel's ID in the path:

```
POST /v1/tunnels/{tunnel_id}/archive
```

You cannot bring it back. Archival is irreversible, so confirm that you have the right tunnel ID and that nothing still depends on the tunnel before you send the request. The Tunnels API is in research preview, and the call needs the `anthropic-beta: mcp-tunnels-2026-06-22` header.